For a concert ticket shop, a developer wants customers to type a question, see it appear in the chat, and get a waiting indicator while Claude prepares the answer. At present the page just sits still during lookups.

The Python Streamlit app in Anthropic's customer support example handles a new message this way, where `chatbot` is an instance of its `ChatBot` class wrapping the Anthropic SDK:

```python
if user_msg := st.chat_input("Type your message here..."):
    st.chat_message("user").markdown(user_msg)

    with st.chat_message("assistant"):
        with st.spinner("Eva is thinking..."):
            response_placeholder = st.empty()
            full_response = chatbot.process_user_input(user_msg)
            response_placeholder.markdown(full_response)
```

The customer's text is echoed first. Within the assistant message and the spinner, the app creates an empty placeholder and calls `process_user_input`, which returns the reply text. The placeholder then renders that reply. Eva is the example's assistant name, so the ticket shop would change the spinner label.